**Anatomy of an Agent Definition File: `test-agent` in the Claude Agent SDK for Python**

The Claude Agent SDK for Python is developed in the GitHub repository anthropics/claude-agent-sdk-python. Among the repository's files is an agent definition file, a Markdown document that names an agent and sets out its instructions. It sits at `.claude/agents/test-agent.md` and reads in full:

```markdown
---
name: test-agent
description: A simple test agent for SDK testing
tools: Read
---

# Test Agent

You are a simple test agent. When asked a question, provide a brief, helpful answer.
```

The file has two parts. The first is front matter, a block of key-value fields placed at the top of the document between two lines that each contain only `---`. Three fields appear there. The `name` field identifies the agent as `test-agent`. The `description` field states its purpose, "A simple test agent for SDK testing", which marks it as a test fixture, something kept in the repository for testing the SDK. The `tools` field has a single entry, `Read`.

Everything after the closing `---` is the second part, an ordinary Markdown body holding the agent's instructions. It opens with the heading "Test Agent" and continues with two sentences. The first tells the agent what it is, a simple test agent. The second tells it how to respond: when someone asks a question, it should give an answer that is brief and helpful.